**Q: My Theme examples backdrop is missing when I open a new session, and it never turned up in my SSH session. Is something broken?**

Both cases are known limits of Anthropic's Theme examples plugin for the Claude Code desktop window. In a new session, and after `/clear`, no theme shows until you send a message. A reopened archived session likewise shows none at first. The SSH case has a different cause: a session that runs elsewhere, such as over SSH or in WSL, shares no saved theme with the sessions on your local machine, so a theme you saved locally is not carried over to it.